**Q: I was taught to always include some user text in a user message. So next to my `tool_result` I put a short note. Harmless, right?**

It can backfire. In the Claude Messages API, a text block such as `{"type": "text", "text": "Here's the result"}` placed right after a `tool_result` block is a common cause of empty responses with `stop_reason: "end_turn"`. The history then shows user text after every tool result, and Claude ends its turn to follow that pattern.

When you answer a `tool_use` block from a model such as `claude-opus-5-6`, send only the `tool_result`, with a `tool_use_id` that matches the call's `id`. In Python, for a calculator call with the ID `toolu_123`:

```python
{
    "role": "user",
    "content": [
        {"type": "tool_result", "tool_use_id": "toolu_123", "content": "6912"}
    ],
}
```